**Duplicates and gaps while paging through connector requests**

A script that pages through a Claude Enterprise organization's requests from claude.ai's connector directory may see the same entry twice or miss one altogether. That can happen when a member asks for the connector again mid-run. Likewise, with `status[]=pending` set, an entry that gets a decision partway through will be absent from the pages still to come. The cause is that the List Connector Requests endpoint of the Claude API's beta Connectors API re-evaluates its filters for every page it returns.